**Q: Once Claude Managed Agents is posting webhooks to my server, how do I check that a request is legitimate?**

Verify its HMAC signature. HMAC is a signature computed with a key over a message, and verifying it is one of the two main parts of working with Claude Managed Agents webhooks. The other part comes earlier: registering the endpoint that will receive the deliveries.

Take the verification procedure from the Webhooks page of the Managed Agents docs on platform.claude.com, and don't assume that code written for another provider's webhooks will carry over. The same page lists the supported event types and the delivery semantics, both of which affect how you write the handler.